`managed-agents-2026-04-01` is the beta header that Amazon Bedrock requires for Claude Managed Agents memory store requests. Memory stores, which are in beta, let an agent retain information from one session to another. On Amazon Bedrock, `agent-memory-2026-07-22` should not be sent. This differs from the Claude API, Claude Platform on AWS, and Claude Models on Google Cloud (Anthropic managed), where `agent-memory-2026-07-22` is the required header for memory store calls.